The "not OSE-confirmed" branch of Anthropic's `k12-lesson-plan-creation` skill applies when a conversation shows no sign that the teacher uses OpenSciEd (OSE). Claude still uses the OpenSciEd materials in the Learning Commons Knowledge Graph, but as an HQIM (high-quality instructional materials) design exemplar: it draws on their phenomenon selection, practice foci and task logic to calibrate quality, then writes original content. The plan must avoid OpenSciEd-specific terminology, so it has no "consensus model", no driving question framing, and no OpenSciEd unit or lesson references.